Planners at a concert promoter use Claude for Microsoft 365, engineers use Claude Code in the CLI, marketers use Claude in Chrome, and everyone pings Claude Tag in Slack. The developer budgeting a prompt-review service multiplies the estimate by four.

One build is enough. Inference hooks run on Anthropic's servers, after a request leaves the client and before the model runs, and ask the organization's AI security server to allow or deny it. A single hook governs conversations across all Claude products in a Claude Enterprise organization, including but not limited to those four plus claude.ai and Cowork. It applies on the web, in the desktop or mobile apps, in the CLI and in Slack, with nothing to install on devices.

Governed requests are the inference requests behind a user's conversation or session. File checks, in beta, cover less: only some uploads on claude.ai.